**Tools still cached, everything else rewritten**

Midway through a long Claude API session, a user flips a setting, and the next request must rewrite the cached system prompt and conversation history, though the cached tool definitions remain valid. That pattern (tools tier kept, system and messages tiers gone) matches four kinds of request change. The system prompt content was altered, `speed` was given a new value, web search was toggled, or citations were toggled.